A person who keeps appointments in GoHighLevel and wants to manage them from Claude has several recurring jobs: looking over the week, spotting open times, and adding, rescheduling or cancelling bookings. There are also tomorrow's visits to confirm, no-shows to list and time off to block. The Claude marketplace lists a MakeBox plugin for these tasks, which books, moves or cancels only once the user has approved. Its name is Appointment Booking for GoHighLevel.